**Q: I count 31 actions in Claude's browser use tool, but Claude gets 27. Which are missing? I need the one for uploading a PDF.**

Four members of `browser_toolset_20260801` are disabled by default: `file_upload`, `read_console`, `read_network`, and `javascript_exec`. They appear only after you enable them in `configs`:

```json
{
  "type": "browser_toolset_20260801",
  "configs": {
    "file_upload": { "enabled": true }
  }
}
```

`file_upload` sets the files on a referenced file-input element. It needs `paths` (files on your executor's filesystem), `document_ids` (documents your application has staged), or both; at least one is required. Leave it off unless the task needs it, since webpages can contain text written to manipulate Claude.